`app.openLink` is what an MCP app widget must use to open external links, according to the directory checklist of the `build-mcp-app` skill in the `mcp-server-dev` plugin. The checklist adds a second step for Claude connector directory submissions: each origin, for example `https://api.example.com`, is declared in the connector's *Allowed link URIs*. With the origin declared there, the link skips the confirm modal.